**Q: Are there a few fast sanity tests for a Zoom Meeting SDK Electron build, before I spend the afternoon in a debugger?**

Yes. The partner-built Zoom plugin in Anthropic's knowledge-work-plugins repository includes a Meeting SDK Electron preflight runbook with three checks that it calls quick probes:

- Init/auth, meaning SDK initialization and authentication, succeeds before any join/start attempt.
- The join/start flow completes once on the target platform without stale state.
- The core media controls (audio, video and share) respond to expected events.

The runbook is meant to be used before deep debugging, and it follows these probes with a fast decision tree that maps common symptoms to likely causes.